Feeling guilty about a dormant account, a bookshop owner announces she will post twice a day starting Monday. She has tried that before and stopped after a week.

The social-content-engine skill in Anthropic's Small Business plugin advises a different approach to cadence, the rate at which posts go out: pick one the owner can actually sustain, then hold it. Its reasoning is that "three good posts a week beats fourteen mediocre ones followed by a three-month silence," and it says that burst-then-silence pattern is the one almost every owner arrives with. For a solo owner with no marketing help, the skill's workable starting cadence is 2 posts a week and 1 email a month. If the bookseller works alone, that is the pace her calendar would start from.